**Q: Our team has plain Messages API scripts plus a couple of agents on Claude Managed Agents. Does one Claude Sonnet 5.6 migration checklist cover the whole lot?**

It covers only the scripts. The Claude Sonnet 5.6 migration guide is written for code that calls the Messages API, so its model ID change, request rules and checklist are the ones to apply to your scripts. Agents that run on Claude Managed Agents have their own procedure: the steps for moving an agent to a new model. Plan two pieces of work, one following the migration guide for the Messages API code and one following the Managed Agents steps for the agents.